The Brand24 app in Claude lets a user put questions to Claude about three subjects: their brand, their competitors or their campaigns. Claude's answers draw on the user's Brand24 data. Brand24's listing in the Claude marketplace presents this question-and-answer approach as an alternative to three kinds of manual work: digging through dashboards, exporting reports and analyzing mentions by hand.